**Does "resolved" in `org_library_submission_resolved` mean the plugin was approved?**

Not always. The Compliance API endpoint `GET /v1/compliance/activities` uses that type in three situations: a member's skill or plugin submission to the organization library was accepted, it was denied, or an accepted submission finished publishing. Read the `decision` field to get the outcome; its values are "accepted", "denied" and "unspecified". For an accepted submission, `destination_marketplace_id` names the marketplace it was accepted into, while a denial leaves that field empty. To know precisely what was judged, use `source_plugin_version_id`, which identifies the exact version that the decision applied to.